**Which role should hold a `document` block?**

Beginner question. I thought I could put a reference file in an `assistant` message so it looks like Claude already has it.

**Answer:** Put it in a `user` message. In Claude API version `2026-10-21`, a `document` block sitting directly in an `assistant` message makes the request fail with a 400 error.

The check is about direct placement. A document nested inside another block is still accepted, for example the document within a web fetch tool result that Claude returned earlier. So move the documents that you supply yourself into `user` turns, and send back Claude's web fetch results with their nested documents in place.